**List RBAC Groups (`GET /v1/organizations/rbac_groups`)**

List RBAC Groups is a Claude API endpoint that returns the RBAC (role-based access control) Groups in a Claude Enterprise tenant. It is called with the HTTP method `GET` on the path `/v1/organizations/rbac_groups`. The endpoint is part of the RBAC Groups API, which is available to Claude Enterprise organizations only. Results come back in pages, with the groups in the `data` array of the response.

```
GET /v1/organizations/rbac_groups
```